A pure talking-head segment, in the QuickDesign skill's decision tree for multi-segment videos, is one where the on-screen model talks or voices over with no major prop or pose change from the previous segment. For such segments the skill says to generate no new image and reuse the source reference image, since a single reference works for the whole video. The cost is 0 image edits. The skill describes this as the typical case, giving a UGC promo in which the model just speaks across segments as its example.